Six required parts make up a summary of research notes in the research-agent demo from anthropics/claude-agent-sdk-demos, one of Anthropic's GitHub repositories. It begins with an Executive Overview and Key Insights, continues with Detailed Findings by Topic, then covers Contradictions and Uncertainties and Knowledge Gaps, and ends with a Source Quality Assessment. The slash command that sets these requirements for Claude is `/summarize`.